**Schema complexity limits: 256 strict tools on Claude Sonnet 5.6**

Schema complexity limits on the Claude API cap how much schema a request can contain, including how many tools can use strict tool use. Claude Sonnet 5.6 raises these limits above those of Claude Sonnet 5.5. One request to Claude Sonnet 5.6 can include 256 strict tools, and one request to Claude Sonnet 5.5 can include 20.